# Recipe: generate MCP connector arguments from one Python list

An application that uses the MCP connector (beta) sends two arrays with every Messages API request. `mcp_servers` explains how to reach each remote Model Context Protocol (MCP) server, by URL and authentication. The `mcp_toolset` entries in `tools` select and configure each server's tools. A request may connect to several servers at once, and deriving one array from the other keeps the two in step.

```python
import anthropic

servers = [
    {"type": "url", "url": "https://tickets.example.com/sse",
     "name": "tickets", "authorization_token": "YOUR_TOKEN"},
    {"type": "url", "url": "https://wiki.example.com/sse", "name": "wiki"},
]
toolsets = [{"type": "mcp_toolset", "mcp_server_name": s["name"]} for s in servers]

client = anthropic.Anthropic()
response = client.beta.messages.create(
    model="claude-opus-5-6",
    max_tokens=1000,
    messages=[{"role": "user", "content": "What tools do you have available?"}],
    mcp_servers=servers,
    tools=toolsets,
    betas=["mcp-client-2025-11-20"],
)
print(response)
```

**Why the comprehension helps.** Every server needs a unique `name`, and exactly one toolset must refer to it through `mcp_server_name`. As long as the names in `servers` differ, the loop yields one toolset per server.

**Why only one entry has a token.** In this scenario the ticket server requires authentication, so its OAuth Bearer token goes in that entry's `authorization_token`. The wiki server needs none.

**What the toolsets allow.** They contain nothing beyond `type` and `mcp_server_name`, so all tools on both servers are enabled with default configuration.

**How the call is made.** The Python SDK method is `client.beta.messages.create`, and the `betas` value here is the one that Anthropic's basic example passes.